**How many accumulators for three open streams?**

*I've got the session stream plus two subagent thread streams open in Claude Managed Agents, all with previews on. One shared accumulator, or several? And do thread events parse differently?*

Use three, one accumulator instance for each stream connection. Parsing stays the same, since the beta preview events `event_start` and `event_delta` have an identical shape on thread streams and on the session-level stream.

The accumulate-and-reconcile pattern therefore applies unchanged on every connection:

1. Note the `id` announced by `event_start`.
2. Append each `delta.content.text` to the entry at `(event_id, delta.index)`.
3. Replace the preview when the buffered `agent.message` with that `id` arrives.
4. Close any leftover preview on `span.model_request_end`.